**Q: I hit an error while clearing an attestation on the Security posture page. Is it safe to assume the text I wrote is gone anyway?**

That assumption is not safe. The text you wrote is the attestation's comment, the written answer saved when someone attests to a security control on the Security posture page in claude.ai. Normally Anthropic stores that comment until the attestation is cleared or is deleted along with your organization.

An error changes the picture: if one occurs while someone is clearing an attestation, the comment might remain stored. The same caveat applies to an error during a replacement, when someone attests again to the same control.